**Q: In the S&P Global plugin's earnings preview, it's only the numbers that need links to the appendix, right? Commentary can stay as plain text?**

Qualitative claims need links too. The earnings-preview-single skill, in the S&P Global plugin of Anthropic's financial-services repository, requires every factual claim in the report, numeric or qualitative, to be an `<a class="data-ref">` tag linking to its entry in the appendix, the table that documents the report's sources. No fact should appear without a traceable source there. The skill gives one example of each kind:

```html
<a href="#ref-1" class="data-ref">$152.3B</a>

<a href="#ref-25" class="data-ref">management flagged tariff headwinds as the primary margin risk</a>
```